# What an import leaves behind in the Anthropic Terraform provider

When the Anthropic Terraform provider imports an existing object, Terraform can draft its resource block. With an `import` block in place, this command writes the draft:

```bash
terraform plan -generate-config-out=generated.tf
```

The draft is missing several kinds of value, and each kind has its own place.

Secrets can't be imported at all. They belong in write-only arguments, whose names end in `_wo`. Vault credentials have such arguments, and so does a deployment's GitHub repository.

Skill files can't be imported either. You write them into the `file` blocks of each skill.

URLs are missing for a different reason. They are sensitive, so the generated configuration sets them to `null`. The places to fill are every agent's `mcp_servers` and two arguments of vault credentials, `mcp_server_url` and `token_endpoint`.

Telemetry headers are a separate case. An `anthropic_beta_telemetry_destination` sends request headers to your observability platform, and one of them may be that platform's API key. The destination keeps those headers after it is imported. Because the API never returns their values, the draft contains no `headers_wo` argument. If you want Terraform to manage the headers, set `headers_wo` and a new `headers_wo_version` in a single apply.

Add the secrets, skill files and URLs directly in `generated.tf`. Run `terraform plan` to see whether the result is what you intended, and then run `terraform apply`, which completes the import.